Shop owners who install a shipping box optimizer plugin pick their Claude model from a dropdown that spans several generations. The plugin's author wants the model to reason before choosing a box, and one hardcoded setting does not suit every choice.

Extended thinking in the Anthropic PHP SDK is configured per model generation. Claude Fable / Mythos 5/5.1/5.2, Opus 4.6+ and Sonnet 4.6+ should use adaptive thinking, in which Claude decides for itself when and how much to think. Older models take a fixed budget of thinking tokens, which must be at least 1024 and less than `maxTokens`.

```php
$thinking = $isNewerModel
    ? ['type' => 'adaptive']
    : ['type' => 'enabled', 'budgetTokens' => 4096];

$message = $client->messages->create(
    model: $model,
    maxTokens: 16000,
    thinking: $thinking,
    messages: [['role' => 'user', 'content' => $orderDetails]],
);
```

Here 4096 satisfies both limits for the older models.